# How to add a platform client to the Anthropic Python SDK

Platform clients, such as `AnthropicAWS`, `AnthropicFoundry` and `AnthropicGoogleCloud`, have their own authentication. The contributor guide `CLAUDE.md` in anthropics/anthropic-sdk-python sets out what a new one needs.

**1. Put it in the right place.** The SDK's code generator writes platform clients to `src/anthropic/_cloud_clients/` and their tests to `tests/cloud_clients/`. The modules of the same names in `lib/` do nothing but re-export them. A new client gets a package of its own, holding `_client.py` and an `__init__.py` that exports only the client classes.

**2. Resolve configuration in the right order.** An explicit constructor argument beats an environment variable. Read the variable only when the argument is `None`.

**3. Override `copy()`.** Every platform client defines its own `copy()` and then sets:

```python
with_options = copy
```

Inside the method, build the copy with `self.__class__(...)`, or call `super().copy(...)`, which does the same thing and is what `AnthropicAWS` uses. This override is how the client's own auth survives a copy. The step applies to a new client and also to any new constructor argument on an existing one.

**4. Stay off the first-party credential chain.** The check `_is_base_client()` keeps subclasses of `Anthropic` away from that chain, because they bring their own auth. The three clients named above are such subclasses.

**5. Handle bearer tokens with a scoped sub-client.** If a helper authenticates with a bearer token, it gets a scoped sub-client from `_copy_client_with_bearer_auth`. It does not pass the token through per-call `extra_headers`.